After a dependency upgrade, forty tests in a recipe app's backend fail. The developer has been pasting error output into a chat with Claude, applying the suggested change, rerunning the suite and pasting again.

That cycle is the canonical software-development loop: inspect the code, make an edit, run the tests, repeat. Claude Platform covers it with two tools. The text editor tool reads and modifies files, and the bash tool runs tests and build commands.

```json
{
  "tools": [
    { "type": "text_editor_20250728", "name": "str_replace_based_edit_tool" },
    { "type": "bash_20250124", "name": "bash" }
  ]
}
```

The text editor's `name` is `str_replace_based_edit_tool`. Both tools are client-executed, so the developer's application decides which files and commands are reachable. If the agent ever operates on untrusted code, it should have a constrained working directory and a command allowlist.